**Conflicting links between organizations and user profiles**

A customer's link to your app can collide with an existing one in Claude Platform OAuth, which is in beta. Perhaps their Claude organization is linked to your app under some other user profile, or the profile in your request is linked through some other organization. A conflict like this is reported on the redirect URI. It can also arise later, in the gap between approval and exchanging the authorization code, and then the token endpoint reports it. Both places use the error code `user_profile_already_linked`.